The Medidata connector in Claude is intended for four clinical trial roles. Clinical Feasibility Leads/Strategists define global site criteria and validate that proposed site lists align with recruitment goals and protocol requirements. Study Managers review final site recommendations and act as the final decision-makers for site approvals. Site Selection Managers/Specialists build preliminary site and investigator lists and turn feasibility survey responses into ranked selection packs for sponsor review. Country Managers validate proposed site lists locally, vetting investigator interest and workload.